**`BetaAnthropicHumanReview` and `BetaAnthropicHumanReviewParam`**

`BetaAnthropicHumanReview` is the object that holds a Workspace's human review setting in the Claude platform's beta Workspaces API. Its counterpart, `BetaAnthropicHumanReviewParam`, sets whether Anthropic's human review applies to the Workspace's inference data. The two objects each have a `type` field, and in both cases it takes `"disabled"` or `"enabled"`.

```
type: "disabled" or "enabled"
```